**Q: Our company already pays for Biopharma OS. I'm assuming we don't have to buy anything extra to use the DrugBank plugin in Claude. Is that right?**

Yes, that is right. Existing Biopharma OS customers can connect directly to the DrugBank plugin for Claude, with no additional purchase. The requirement is that the Biopharma OS account is active, because the plugin works only with an active account. Biopharma OS is the DrugBank product that the plugin brings into Claude for drug, target and pipeline evaluation, so someone without such an account needs one before using the plugin.